**Q: How do I get product thumbnails to show up in an MCP app carousel? Pointing `<img>` tags at remote URLs isn't working.**

Remote images fail because the widget iframe's CSP (Content Security Policy) blocks remote `img-src`, according to the widget-templates reference of the `build-mcp-app` skill in the mcp-server-dev plugin of anthropics/claude-plugins-official. The recommended approach moves the download to the server. Fetch each thumbnail server-side in the tool handler, embed it as a `data:` URL in the JSON payload that the tool returns, and have the widget render its images from those URLs. The reference also says to add `referrerpolicy="no-referrer"` as a fallback.